# Questions and answers for a team considering GitLab through the Claude Marketplace

**What kind of product is it, and who uses it?**
GitLab appears on the Claude Marketplace marked "Powered by Claude". Its listing calls it a unified DevSecOps (development, security and operations) platform. Developers, security teams and platform teams are the users it names, and they use GitLab to plan, build, secure and ship software.

**Would developers have to move to new tools?**
The listing says that they would not need to leave their existing workflow. One of its points is headed "Work in the tools your teams already use", and it describes connecting GitLab with Claude-powered agents so that developers stay productive where they already work.

**What keeps the agents' actions accurate?**
GitLab's answer is GitLab Orbit. The Claude-powered agents are orchestrated through GitLab Duo Agent Platform, and the listing says that Orbit keeps those agents grounded in the team's repo data, in its dependencies and in the current context of the project, so that their actions stay accurate.

**Can GitLab be bought through the Claude Marketplace?**
Yes, it is available there, and the listing includes a "Request to buy" option.

**Does an existing agreement with Anthropic count toward it?**
If an organization has an existing Anthropic commitment, it can apply that commitment to the GitLab purchase on the Claude Marketplace. The listing directs organizations to contact the team to find the right path for their situation.